**Is there a way to get Claude Code to work with my Asana tasks?**

Yes. The Claude plugin marketplace lists a plugin called Asana, a project management integration for Claude Code. It connects Claude Code to Asana's V2 MCP server, which is at https://mcp.asana.com/v2/mcp. Through that connection you can create and manage tasks, search projects, update assignments and track progress from inside Claude Code. One step comes before any of that works: the plugin needs a one-time setup of your own Asana OAuth app, and you run `/asana-setup` after installing it.